A developer at a language school wants Claude to write practice sentences for 40,000 vocabulary words. He knows how to write one Messages API call but is unsure how to package thousands of them together.

In the Message Batches API, the body of `POST /v1/messages/batches` has one `requests` array, which holds at least 1 and at most 100,000 items. His 40,000 words fit in a single batch. Every item is an object with two parts: a `custom_id` string that he chooses, and a `params` object that carries the Messages API creation parameters for that one request.

```json
{
  "requests": [
    {
      "custom_id": "word-00001",
      "params": {
        "model": "<model name>",
        "max_tokens": 200,
        "messages": [{"role": "user", "content": "Write a practice sentence using 'harvest'."}]
      }
    }
  ]
}
```

He replaces `<model name>` with the model he wants and adds one such item per word.